To find out which RBAC Groups in an organization have Claude Code managed settings, and which of them rank above the others, a client needs only one request. The groups come back highest precedence first. The call is a `GET` to the `rbac_groups` collection of the Claude Code Managed Settings API, a beta organization API on the Claude platform:

```
GET /v1/organizations/claude_code/managed_settings/rbac_groups
```